**A colleague told me the D&B Risk Analytics plugin for Claude only does screening. Is that right?**

No, screening is one of several workflows. Dun & Bradstreet's listing in the Claude marketplace says that teams can use D&B Risk Analytics to execute risk workflows "such as KYC/KYB, entity resolution, screening, alert triage, and more". Four kinds of work are therefore named outright, and the closing "and more" marks that list as open. KYC and KYB stand for know your customer and know your business. According to Dun & Bradstreet, these workflows draw on relationship-aware business context from the D&B Commercial Graph™.